# Troubleshooting: file uploads from Claude to a Python MCP server

These entries apply to a Claude connector written in Python that receives files through the experimental MCP extension `io.modelcontextprotocol/files`. The versions involved are `mcp` 2.3.0 and `fastmcp` 4.0.10.

**The tool asks for an upload, but no file arrives.**
Look at which server class hosts the tool. `MCPServer` from `mcp` 2.3.0 and `FastMCP` from `fastmcp` 4.0.10 take an upload request that a tool returns as a dictionary and turn it into an ordinary result. Claude then has no upload to perform. Move the tool to the low-level `Server` from `mcp.server.lowlevel`.

**The tool refused the file, but the refusal reads as a success.**
The `complete` result probably lacks a valid `content` list. In that case the SDK can drop `isError`. Give every `complete` result its `content`:

```python
return {
    "resultType": "complete",
    "isError": True,
    "content": [{"type": "text", "text": "This tool doesn't take a file's data in the call."}],
}
```

**You switched to the low-level `Server` and are unsure what a handler returns.**
Return dictionaries, and include `resultType` in each one. A `tools/list` result needs two more keys, `ttlMs` and `cacheScope`.

**A request without any token reached the tool.**
Check whether `AUTH` or `TOKEN_VERIFIER` was removed while adapting Anthropic's sample. Both have to stay, because without them an unauthenticated call gets through to the tool. `AUTH` is an `AuthSettings` from the SDK. Its `issuer_url` is the URL of your authorization server, and its `resource_server_url` is the address of your connector. `TOKEN_VERIFIER` is the object whose `verify_token` method checks each token.